Roots in the Model Context Protocol (MCP) make file discovery faster. A root is a file or folder on the local machine that an MCP server has been granted access to, and Claude looks only in those approved directories when it needs to find a file. If a user asks to convert biking.mp4 without giving a path, the search stays focused on the granted folders.